**Headline figures in the `daily-production-report` page**

Headline figures form the third part of the morning report page that the Claude for Manufacturing skill `daily-production-report` produces. They are good output against plan, total output beside good output when the two differ, OEE (overall equipment effectiveness) with its three components of availability, performance and quality, downtime minutes, and scrap at standard cost, which is an estimate. Each caveat is placed on its own figure.